Trusting an automated ticket router, and adjusting it when necessary, is easier when the support team can see why a ticket landed in a given category. Many traditional ML (machine learning) models reveal little about how they reach a decision. A team that needs reasons for classification decisions can get a brief one for every ticket by routing with Claude.